Faster verification, rather than no verification, is the stated aim behind the spreadsheets produced by Anthropic's corporate-legal tabular review. A value in one of its cells points a reviewer toward an answer that still has to be checked, so it counts as a lead and cannot be treated as a finding. A person still needs to read the underlying document. This limit is written into the `tabular-review` skill of the `corporate-legal` plugin.